Kenji is a freelance consultant who built a Claude Code plugin for drafting project proposals. Many people who would benefit from it work on claude.ai or in Cowork, and he has no way to send files to each of them.

The route that fits is submitting the plugin to Anthropic's directory. A plugin is a directory of components, such as skills and agents, with a `plugin.json` manifest that names it. The submission has to pass review first. After it passes, people can add the plugin on claude.ai and in Cowork, and it reaches Claude Code through their account. Kenji should keep in mind that the same folder installs on claude.ai and in Cowork with a different subset of components. His other two options are sending the directory or a `.zip` to a few people, or listing the plugin in his own marketplace.